`CLAUDE_CODE_PROCESS_WRAPPER`, `CLAUDE_CODE_SYNC_SKILLS`, `CLAUDE_CODE_SYNC_PLUGINS`, `CLAUDE_CODE_PLUGIN_CACHE_DIR`, and `CLAUDE_CODE_PLUGIN_SEED_DIR` are examples of variables that change how Claude Code starts or syncs. The `env` key in project settings (`.claude/settings.json`) and local settings (`.claude/settings.local.json`) can't set them. Variables for your claude.ai sign-in are blocked in those files too, such as `CLAUDE_CODE_OAUTH_TOKEN`, `CLAUDE_CODE_OAUTH_REFRESH_TOKEN`, and `CLAUDE_CODE_OAUTH_SCOPES`. Set these in the shell, user settings, or managed settings instead.